# Connectors, MCP and the Claude Directory

A Claude connector rests on the Model Context Protocol, abbreviated MCP. A developer builds an MCP server, and that server can be submitted to Claude's directory, where published connectors are listed. Anthropic reported on June 8, 2026 that more than 300 third-party connectors were in the directory and that millions of people used them daily.

Anthropic's announcement of that date, titled "Observability for developers building connectors," addressed two stages in a connector's life. The first is entry into the directory. From that point, a developer wishing to list an MCP server could make the submission directly in Claude, which the announcement also describes as submitting in-app. The second stage comes after publication, when the developer needs to know how the connector is doing. For this, Anthropic added the ability to monitor a connector's performance across Claude products through a dashboard.

The phrase "across Claude products" reflects the fact that a connector's use can come from more than one product. One function of the dashboard is to break usage down along those lines. It sets tool calls from Claude, Claude Code, Cowork and more side by side for comparison. An owner reading that comparison learns where users are engaging with the connector, instead of seeing only a single combined total.